The dashboard for a chess-and-puzzle club's answer bot shows an odd split after a prompt change: the mean response time dropped sharply while an ordinary question feels only a little faster.

Anthropic saw the same shape with a single Claude Opus 5.5 agent on Humanity's Last Exam, a set of expert questions with exact answers. Adding a sentence saying that time matters and an elapsed-seconds clock such as `[elapsed 252s]` lowered average time by 43% and average cost by 37%, because a few very long questions were cut short. The typical question took just 14% less time.

Accuracy deserves a separate check. With Claude Opus 5 judging, the score showed no clear change (0.9 points lower). A second grader, Claude Opus 4.6, scored it 1.9 points lower (95% interval 0.2 to 3.7 lower). The club should track both mean and median, and grade answers more than one way.